A tooling engineer runs experiments inside a throwaway virtual machine, where nothing is worth protecting. On the command line she launches Claude Code with `--dangerously-skip-permissions`, and she wants the same behavior in the Claude Desktop app.

The equivalent in the **Code** tab is Bypass permissions mode, with the settings key `bypassPermissions`. Claude skips most permission prompts in this mode. It should be used only in sandboxed containers or VMs like hers.

"Most" doesn't mean all. Checks can still stop actions that no mode auto-approves, and they can stop desktop actions such as deleting a session, although archiving a session does run. On Pro, Max, and Ultra plans she first enables "Allow bypass permissions mode" in **Settings > Code** or **Settings > Claude Code**, while organization policy controls it on Team and Enterprise. Cloud sessions don't offer the mode.